A contributor to the Model Context Protocol (MCP) project who has stayed active for at least 2-3 months, made several contributions, and had at least one pull request merged or one contribution accepted has built the record needed for the next role. Two further conditions remain: turning on two-factor authentication on GitHub, and passing the 7 days after nomination without an objection from those who already hold the role. These are the requirements for becoming an MCP Member.